**Q: Our analyses run for hours, and I heard SEP-1686 added push notifications so the agent isn't blocked. True?**

Not quite. SEP-1686 (created 2025-10-20), the Model Context Protocol (MCP) proposal that introduced tasks, separated two needs. For operations in the range of a few minutes, the ideal it described was concurrent, pollable tool calls, and the proposal supports that case. For analyses on the order of hours, the ideal was some form of push notification system that avoids blocking agents. SEP-1686 only offered a framework that could be extended to support that second case.

The proposal is a historical record of the experimental tasks feature in the `2025-11-25` specification, so consult the current MCP specification and its changelog for what is required now.